A tutor running online maths classes in a browser app built on the Zoom Video SDK for Web wants to save each lesson so students can rewatch it. The Zoom plugin's Video SDK reference in anthropics/knowledge-work-plugins says that only the host, the participant with role=1, can start or stop recording. The tutor's session therefore has to be the host, and a student's browser cannot trigger it.

The host gets a recording client from the main client and calls the cloud recording methods. Status changes come back as an event on the main client.

```javascript
const recordingClient = client.getRecordingClient();

await recordingClient.startCloudRecording();
await recordingClient.stopCloudRecording();

client.on('recording-change', (payload) => {
  console.log('Recording status:', payload.status);
});
```

The `payload.status` value from `recording-change` is what the tutor's app reads to learn the current recording state.